The owner of a landscaping company adds up the invoices in his QuickBooks report of what customers owe him. The total looks too high, and he recognizes several jobs on the list that were paid in full.

This problem is the first entry in `gotchas.md`, a reference file of the cash-flow-snapshot skill in Anthropic's Small Business plugin. According to that file, QuickBooks sometimes shows invoices with a USD 0 balance in its accounts receivable (AR) aging exports. Those invoices have already been collected. A forecast that includes them counts money as still to come when it has already arrived, which inflates the projected cash inflows.

To avoid this, the skill tells Claude to keep only AR rows where `balance_due > 0` before computing inflows.